**Q: I want one saved agent available for direct delegation and for workflow runs. List it once or twice? (Claude Managed Agents)**

Twice. The `multiagent` block holds two independent lists: `subagents.predefined_agents` names the agents that the session's agent can delegate to, and `workflows.predefined_agents` names those that a workflow can use. Adding an agent to one leaves the other unchanged. Both are empty by default and follow the same entry rules.

```json
{
  "multiagent": {
    "type": "multiagent_20261001",
    "subagents": {
      "type": "enabled",
      "predefined_agents": ["agent_01J8XkN5uT3vHpLqRfWdY2"]
    },
    "workflows": {
      "type": "enabled",
      "predefined_agents": ["agent_01J8XkN5uT3vHpLqRfWdY2"]
    }
  }
}
```

Claude Managed Agents is in beta, and the `multiagent_20261001` type is not available on Amazon Bedrock.